**Why a morning report might price only scrap**

In Claude for Manufacturing, the morning report puts a price on scrap alone when one particular rate is missing, and it keeps doing so permanently and quietly. Because of that, Claude is instructed to put the question to the plant directly and not to calculate the number itself while setup is running. The rate in question is downtime cost per hour, and the instruction appears in Step 10 of the plugin's `onboarding` skill.